Before running a search, pulling a document or starting a job on the eDiscovery platform, Claude is meant to settle which project it is working in. The tools named for that step are `list_projects` and `set_active_project`, and actions come only after it. This "resolve the project first, then act" order is the workflow given in the Epiq Discover listing in the Claude marketplace.